**I thought everything involving skills was beta. Which beta header do I send when managing custom skills, and is it the same one as for creating agents?**

Two separate APIs are involved, and only one of them takes a beta header.

- **Agent creation** in Claude Managed Agents uses the beta header `managed-agents-2026-04-01`. This covers the call where you attach skills through the agent's `skills` array.
- **The Skills API**, which manages custom skill definitions (the skills your organization creates), is out of beta and needs no beta header.

So the call that creates a custom skill definition goes out with no beta header, while the call that creates an agent referencing that skill by `skill_id` uses `managed-agents-2026-04-01`. If your code assumes that the Skills API is still in beta, that assumption is out of date.